**Vapi MCP: building voice agents from Claude**

Vapi MCP is a connector listed in the Claude marketplace. Its listing describes Vapi as "a platform for building voice AI agents that make and answer phone calls," which covers both directions of a phone line: an agent can place a call and it can pick one up. The connector lets Claude work in the user's own Vapi account, so the user builds and runs these agents by describing what they want. The listing sums up the purpose in one line: "Build, test and manage Vapi voice AI agents from Claude."

Two parts of the connector concern how an agent is put together.

The first is the assistant, the term used when the listing talks about building agents. Through Vapi MCP, Claude can create a new assistant or update an existing one. The listing names four things this covers: prompts, voices, models and first messages. The connector's tools for assistants include `create_assistant`, `get_assistant` and `list_assistants`.

The second is the set of tools an agent uses while a call is under way. Claude can create these and edit them, and the listing gives booking, lookups and call transfers as examples. For this work the connector offers tools that include `create_tool` and `get_tool`.

The word "tool" therefore has two meanings in Vapi MCP. `create_tool` is a connector tool that Claude uses in the Vapi account. A call transfer or a booking action is an agent tool, which the voice agent uses during a call.